**Spotting a model handover among Claude stream events**

An event loop that reads a Claude API stream doesn't need a second stream when a refused request moves to another model. It sees `message_start` only once. Each change of model shows up as a `fallback` block, and the last `message_delta` contains `usage.iterations`. The component that adds the new model's events to the existing stream is the client-side refusal fallback middleware, a beta feature of the Python, TypeScript, C#, Go, Java, PHP, and Ruby SDKs. The Rust SDK and the `ant` CLI lack it.